**I left Claude working on my cloud VM over SSH, the VM never rebooted, and the task still stalled. What else could stop it?**

An expired sign-in is one cause to check. When you use a Claude account, Claude Desktop signs Claude Code in on the remote machine of an SSH session on your behalf. That sign-in does not last forever, and once it expires, a task left running on the remote machine either waits or stops, even though the machine itself is healthy. A session that ended this way can show `Claude Code on <host> stopped when its sign-in ended`. Desktop is what renews the sign-in, so for long tasks it has to stay running and connected to the remote machine.